The match conditions of a federation rule in Anthropic's Workload Identity Federation decide which incoming JWTs are accepted. Four matchers exist: `subject_prefix`, an exact `audience`, a `claims` map of exact claim values, and a `condition` written in Common Expression Language (CEL) for complex logic. They can be combined freely, provided at least one of `subject_prefix`, `claims`, or `condition` is set. Anthropic accepts the JWT only when every configured matcher passes.